**Getting the stream idle timeout to the right developers**

To give developers a longer Claude Code stream idle timeout through a Claude apps gateway, start by listing the policies in `gateway.yaml` that already send them settings. Every such policy for the developers you want covered needs the edit. Look at which key the policy uses, `code`, `cli`, or `settings`, and keep that key. Beneath it goes an `env` entry holding `CLAUDE_STREAM_IDLE_TIMEOUT_MS`, shown here for a policy that uses `cli`:

```yaml
- match: {}
  cli:
    env:
      CLAUDE_STREAM_IDLE_TIMEOUT_MS: "1800000"
```